Forum questions about the Zoom Apps SDK repeat a few themes: an app that fails to load, a variable name that clashes with the CDN build, and uncertainty over which OAuth flow applies. The partner-built Zoom plugin for Claude, which helps plan, build and debug Zoom integrations, gathers the most common of these into one checklist. That checklist sits at `partner-built/zoom-plugin/skills/zoom-apps-sdk/troubleshooting/forum-top-questions.md` in the anthropics/knowledge-work-plugins repository, and its title is "Forum-Derived Top Questions (Zoom Apps)".